An engineering lead must decide whether a newly released model justifies rebuilding her product or only swapping out a component. One precedent comes from Mutiny, a startup that generates branded pitch decks, deal rooms and business cases for sales teams. The arrival of Claude Opus 4 changed what Mutiny decided to build: it re-architected its entire creation experience from constrained, task-specific AI into an agent-first platform. "We really saw an opportunity to re-architect the whole system and make this a very agent-first experience," said Nikhil Mathew, Mutiny's Co-founder and CTO. He described the result this way: "The agent is now multimodal and has tool-based access to do research, build the brand, and design the entire experience." Earlier, each AI task at Mutiny had needed its own guardrails and could not be combined with others.